**Q: Sorry if this is basic, but what is the Zoom Apps SDK called on NPM, and where do I read what changed between releases?**

The Zoom Apps SDK is published on NPM as `@zoom/appssdk`, and its package page is https://www.npmjs.com/package/@zoom/appssdk. The changelog is on the releases page of the GitHub repository zoom/appssdk, at https://github.com/zoom/appssdk/releases. Both links are listed as resources in the migration guide of the zoom-apps-sdk skill, part of the partner-built Zoom plugin in anthropics/knowledge-work-plugins. That guide's upgrade checklist tells you to check the changelog for breaking changes after you update the package in package.json and run `npm install`.